A concert ticketing company wants its Claude API agent to return money for canceled shows, but only after staff approve each case. With async tools, Claude keeps working while the approval call runs, so it might request payment early. The gate belongs in the Python function behind an `issue_refund` tool that takes only the refund's ID:

```python
# Filled by the approval system. Nothing in the conversation can write to it.
approved_refunds: set[str] = set()


def issue_refund(refund_id: str) -> dict[str, str]:
    if refund_id not in approved_refunds:
        return {
            "status": "failed",
            "content": f"Refund {refund_id} has no approval on record. Nothing was paid.",
        }
    # Payment code goes here. Pay each refund only once.
    return {"status": "completed", "content": f"Refund {refund_id} is paid."}
```

Without an approval, the function returns `status: "failed"`. With one, it pays once, taking the amount and payee from the company's own record. The agent loop puts the returned `status` and `content` in the call's `tool_result` block.